On a fitness community app, the moderation filter has two outcomes: block or allow. Set strictly, it removes borderline diet talk and annoys members. Set loosely, it lets repeat troublemakers slide. The team wants something between those extremes.

Content moderation with Claude doesn't have to be binary. The prompt can define several categories representing risk levels, which lets the app adjust how aggressive its moderation is. For example, high-risk queries can be blocked automatically, while users with many medium-risk queries are flagged for human review.

Anthropic's Python example uses a scale from 0 (no risk) to 3 (high risk), with 2 as medium, returned in a `risk_level` field. The app's own code then decides what to do:

```python
risk_level = assessment["risk_level"]  # parsed from Claude's JSON reply

block_now = risk_level == 3
count_toward_review = risk_level == 2
```

To become stricter or more lenient, the fitness team changes which levels trigger which action.